**A tool call right after an idle cloud session wakes**

An idle Claude Code cloud session has just woken, and Claude calls a tool from a Model Context Protocol (MCP) server that a plugin bundles. The server is not connected at that point. The call itself triggers the server's startup and then waits for the connection. This on-demand start applies in cloud sessions to any MCP call aimed at a plugin-provided server that isn't connected yet, with waking from idle as one example.